**Why empty `modules` in the catch handler instead of just refusing?**

*I've always returned `{ refuse }` to block a mod. A colleague's Claude Code policy mod has this in the `.catch` handler of its `plugin.register` hook:*

```javascript
if (e.provides && !next.called) return next({ ...e, provides: { ...e.provides, modules: [] } })
```

On Claude Code v2.1.326 or later, `{ refuse }` keeps the whole plugin out, including its MCP servers and the hooks in its `hooks/hooks.json`. In earlier versions it left out only the hooks module. The line above gives the narrower result. `e.provides`, which requires v2.1.326 or later, lists the plugin's parts by kind. When it's present and `next.called` is false, meaning the check threw before calling `next`, the handler passes the event on with `modules` emptied. The unchecked user mod is stopped while the rest of its plugin loads. Don't rely on this handler for checks that time out.